**Page size and sort direction for compliance review notices**

Twenty notices per page, newest first: that is what List Review Notices (`GET /v1/compliance/review/notices`) in the Claude API's beta Compliance API returns when neither setting is changed. A page can hold as few as 1 or as many as 100 notices, chosen with the `limit` parameter. To read oldest first, send `order=asc` in place of the default `desc`. In either direction, `order` sorts notices by `created_at` and then by `id`.